A wedding photographer wants help chasing late invoices, but she does not want anything sent until she decides the moment is right. She has heard that her demo mail client can do things by itself and things on request, and she needs to pick the right kind.

Anthropic's Email Agent Demo has both actions and listeners, and the key difference is the trigger. Actions are user-triggered: they run when clicked in chat. Listeners are event-triggered: they run automatically. Since she wants to choose when each reminder goes out, an action fits. The demo's action-creator skill writes an action template for the reminder, the agent fills in parameters during the conversation, and a clickable button appears. The operation executes on her click. A listener would be the kind for work that should start on an event, without a click.